**A `421` inside an srt tunnel**

A `421` answer inside a TLS-terminated tunnel of Anthropic Sandbox Runtime (srt) occurs when the ClientHello's server name does not match, or is not a plain DNS name, meaning letters, digits and inner hyphens in dot-separated labels with no trailing dot. That check belongs to `requireHostMatch`, under which the leaf certificate is always the CONNECT target's. Without it, srt mints the certificate for the server name that the client sent, falling back to the CONNECT target if the name is missing or not plain, as with an underscore. All of this happens under `network.tlsTerminate`.